If an administrator saves a Claude Desktop configuration or permission policy in the Enterprise Admin Console while the **Compliance API** switch is on, Anthropic records the save as an event, and the event remains even after the switch is later turned off. Claude sign-ins and role changes are captured under the same rule. Events that occur while the switch is off aren't stored in this record, which is the Compliance API's Activity Feed.